# Code review: parsing Claude structured output in Python

The change under review extracts a name using the Claude API's Python SDK and `claude-opus-5-6`. It calls `client.messages.parse()` and reads `parsed_output` with no checks. Models later than Claude 5.5 can stop with `schema_enforcement_failed`, which signals a response that doesn't match the JSON schema. In that case `content` can be empty, the JSON can be partial or absent, and the response is still billed.

**Finding 1: unhandled exception.** If the JSON is cut short, `parse()` raises `pydantic.ValidationError`, and the error doesn't name the stop reason. A stream helper with an output format raises it too.

**Finding 2: unchecked `None`.** If `content` has no `text` block, `parsed_output` is `None`. The stop reason must be checked before that field is read.

**Suggested fix.** Catching the error is acceptable. The alternative is to call `client.messages.create()` and parse only at `end_turn`:

```python
import json
import anthropic

client = anthropic.Anthropic()

response = client.messages.create(
    model="claude-opus-5-6",
    max_tokens=1024,
    messages=[
        {
            "role": "user",
            "content": "Extract the name: John Smith wants a demo.",
        }
    ],
    output_config={
        "format": {
            "type": "json_schema",
            "schema": {
                "type": "object",
                "properties": {"name": {"type": "string"}},
                "required": ["name"],
                "additionalProperties": False,
            },
        }
    },
)

if response.stop_reason == "end_turn":
    texts = [block.text for block in response.content if block.type == "text"]
    print(json.loads(texts[-1])["name"])
else:
    print(f"No usable output: {response.stop_reason}")
```

This version collects the `text` blocks and passes the last one to `json.loads`. Any other stop reason counts as no usable output, and the `else` branch prints which one it was.